Claude Fable 5.2 and Claude Mythos 5.2 are documented together for migration purposes. In the Claude Platform documentation, one guide carries both names in its title, "Claude Fable 5.2 and Claude Mythos 5.2 migration guide", and it serves developers who are moving to either model from previous Claude versions. This pairing is the exception among Anthropic's migration guides for the latest models, since Claude Opus 5.6, Claude Sonnet 5.6 and Claude Haiku 5.5 each get a guide to themselves.